Claude Code works as an AI agent, and that is the key differentiator between it and Claude.ai. An AI agent is software that can interact with its environment and perform actions to complete a defined goal. For Claude Code, that environment includes your files, your terminal, and your codebase, which it accesses directly in a way that Claude.ai does not.